A paralegal notices that the short list of privacy promises in the team's configuration file is worded differently from the published policy. He wonders which text suggested edits will be based on.

For the policy-monitor skill in the privacy-legal plugin of Anthropic's anthropics/claude-for-legal repository, the actual policy document is authoritative for suggesting edits, and the commitments in the config file are only a summary. The skill loads three sections from `~/.claude/plugins/config/claude-for-legal/privacy-legal/CLAUDE.md`. `## Regulatory footprint`, under `## Who we are`, lists the regimes in scope, such as GDPR, CCPA / CPRA and other state consumer privacy laws, GLBA, HIPAA, FERPA, COPPA, VPPA and CPNI. `## Privacy policy commitments` holds the commitments extracted from the published policy. `## Outputs` gives the outputs folder path, policy document location and last sweep date. The skill tells Claude to read the real policy from the path recorded in `## Outputs`.